Enterprise Frontier Safeguards (EFS, in beta) on Claude Platform on AWS has a waiting period before production use. After you turn EFS on for a workspace, watch your bucket for the first new object under `slab/` or `safeguards-data/slab/`, then wait 10 minutes before sending real traffic. Until then, send the workspace only test requests with no sensitive data. This timing check doesn't work when another workspace already sends data to that bucket; ask your Anthropic account team in that case.